While scoping a support agent for her bike-rental app, Olga keeps having ideas that cannot ship today: filing tickets with approval, a connector whose token she lacks, a second agent. She fears they will be forgotten.

Anthropic's launch-your-agent skill keeps them in `NEXT-DIRECTIONS.md`, the version plan. Whenever something does not belong in v0, the first version launched on Claude Managed Agents, it goes into the file at that moment, at any point in the session. Each item is slotted into a numbered later version (v1, v2, …) with the exact mechanism and a doc link.

Typical entries include write actions with approval gates, network allowlists, read-only memory, vault credentials not in hand, multiagent stages, self-hosted sandboxes, Dreams (memory consolidation, a research preview) and the founder's productized interface. The skill intends the file to read as "a sequence of planned releases, not a list of cuts".